Looking for a model or prompt setting on an environment in Claude Managed Agents (beta) is looking in the wrong place. An environment, whether a cloud environment or a self-hosted sandbox, says where tools and code execute. The model, prompt, and tools are set elsewhere and remain the same under either choice. They live in the agent definition.